Printing Claude's reply in Java, once `client` is an `AnthropicClient` backed by Amazon Bedrock, means streaming the content blocks and keeping the text ones:

```java
client.messages().create(params).content().stream()
    .flatMap(block -> block.text().stream())
    .forEach(textBlock -> IO.println(textBlock.text()));
```

Here `params` holds the model, token limit and user message. In Anthropic's Java SDK it comes from `MessageCreateParams.builder().model("us.anthropic.claude-opus-4-6-v1").maxTokens(1024).addUserMessage("Hello!").build()`. Stay on an SDK version that predates API version `2026-10-21` for this 4.6 model, because Bedrock requests that send it can fail with a 400 error.